Two engineers at a marina disagree about how their berth-booking agent should reach the tide-table function on their own server. One wants to write every step, and the other wants the library to do the routine work.

The TypeScript SDK for Claude Managed Agents supports both approaches to custom tools. In the first, the client writes the whole streaming loop: it reads each `agent.custom_tool_use` event, checks `evaluated_permission`, runs the function when permitted, sends a `user.custom_tool_result` and reconnects when needed.

In the second, the session tool runner, `client.beta.sessions.events.toolRunner`, runs allowed calls, sends their results and reconnects. It has two gaps: it sends no confirmations, and it does not show the agent's messages. The marina therefore still needs its own event loop beside the runner, one that handles `agent.message` and answers paused calls with `user.tool_confirmation`. The runner route needs the latest SDK, because an older runner can run a denied call.